**How do I call Claude from a .NET project?**

*We're a C# team. I was expecting to hand-roll requests, but is there a NuGet package?*

Yes, the Anthropic C# SDK is on NuGet as `Anthropic`:

```bash
dotnet add package Anthropic
```

Bring in two namespaces, `Anthropic` and `Anthropic.Models.Messages`. Create an `AnthropicClient`, then await `client.Messages.Create` for a Messages API request:

```csharp
using Anthropic;
using Anthropic.Models.Messages;

var client = new AnthropicClient();
var message = await client.Messages.Create(new()
{
    Model = Model.ClaudeOpus5_6,
    MaxTokens = 1024,
    Messages = [new UserMessageParam { Content = "Hello, Claude" }]
});
Console.WriteLine(message);
```

`Model.ClaudeOpus5_6` selects Claude Opus 5.6. The request properties are PascalCase (`Model`, `MaxTokens`, `Messages`), and the user's turn is a `UserMessageParam` with its text in `Content`. The final line writes the returned message to the console.